**`SendToAllFromBackground()` in the Zoom plugin's Linux example**

`SendToAllFromBackground()` is the thread-safe send method in the Linux command channel example of the partner-built Zoom plugin (Anthropic's knowledge-work-plugins repository). It makes no Zoom Video SDK call itself. It allocates a `SendCmdContext` on the heap, holding the SDK pointer and the command string, and hands it to `g_idle_add()`, which queues `sendCommandOnMainThread` on the GLib main loop, where SDK calls are allowed.

```cpp
struct SendCmdContext {
    IZoomVideoSDK* sdk;
    std::string cmd;
};

void CommandHandler::SendToAllFromBackground(const std::string& command) {
    // Thread-safe: g_idle_add queues work onto the GLib main loop
    auto* ctx = new SendCmdContext{m_sdk, command};
    g_idle_add(sendCommandOnMainThread, ctx);
}
```